**MCP tunnel setup: two checks before a rerun**

Setup for a Claude Enterprise MCP tunnel has two conditions to check before running it again. One is the certificate option: when it is your own server certificate, setup doesn't run, and `kubectl apply` requires that option. The other is the token. Setup can need one, for example to add its certificate authority (CA) to the tunnel. If it needs a token and has none that is valid, use the procedure for running setup with a new token in place of a plain rerun.